A developer maintaining a retailer's inventory-forecasting agent has `cma-values.yaml` open. The agent runs on self-hosted Claude Managed Agents, and the sandbox chart needs reinstalling because GKE removed the Agent Sandbox `v1alpha1` API before this environment switched to `v1beta1`. He figures that this is a good moment to tidy the outbound network settings too.

It is the wrong moment for that. Reinstalling leaves old policies in place, so no other `egress` or `gke` value should change. Before the reinstall, the sandbox values file needs just two pieces of attention. First, delete `gke.sandboxAPIVersion` if it is set. Second, look for `image.tag` or `image.references`, and confirm that whatever is there matches the release that the server runs. With those two things done, he can go on to the reinstall commands from the top directory of the server's release archive.